# Troubleshooting: `HIPAA` is missing from `/status` in Claude Code

**Applies to:** local Claude Code sessions in Claude Enterprise organizations that use the HIPAA configuration, in either its earlier (local mode) form or its unified form. Both forms look the same in a local session.

**Symptom.** The **Status** tab of `/status` doesn't list `HIPAA` on the `Organization configuration` line. A configured session lists it, and shows two other signs. It prints `Per your organization's policy, some features are limited · /status for details` when it starts, and its footer carries a `HIPAA configured` tag at the right, below the prompt. That tag read `HIPAA` before v2.1.286.

**Rule out timing.** A running session that is in use needs up to about an hour to receive a newly applied configuration. To skip the wait, quit the session and run `claude` again, which fetches it immediately.

**Check three causes in this order.**

1. *The wrong account or connection.* `/status` should name your organization on the `Organization` line. It should show no `API provider` line and no `Anthropic base URL` line. The first appears only when the session uses a cloud provider or a Claude apps gateway, and the second only when `ANTHROPIC_BASE_URL` is set.
2. *A blocked policy fetch.* The organization policy tells Claude Code that the HIPAA configuration is on. Look for an `Organization policy` line in `/status`, which gives the cause. You can read the same line outside a session:

   ```bash
   claude doctor
   ```

   It reports where Claude Code loaded the policy from, or why the policy didn't load. Allow `api.anthropic.com` through your proxy, then restart Claude Code.
3. *The configuration isn't applied yet.* Ask the Primary Owner of the Claude organization whether they have applied it.